To get a severity and an owner attached to every incoming escalation, a support team has no need to ask Claude ticket by ticket. One message in the escalations channel, sent once, gives Claude Tag the triage job as a standing responsibility. Each later escalation then receives Claude's severity and owner in its own thread, tagged or untagged, as long as proactive replies are switched on for that channel.